Speeding up a lawyer's review without replacing it is the role that Anthropic assigns to its Claude for Legal plugins. Reviewing, verifying and taking responsibility remain with the lawyer. On their side, the plugins gate irreversible actions, label each citation by its source, and flag points on which they are unsure. The project's QUICKSTART.md applies this to everything the plugins produce, describing all output as a draft for attorney review.